# Troubleshooting: Running Out of Usage on the Claude Pro Plan

**Symptom:** A Claude Pro subscriber reaches a usage limit after fewer messages than on another day.

**Why the count changes:** The number of messages that Pro allows is variable. It depends on three things:

- the length of each message, which includes the length of any attached files;
- the length of the current conversation;
- the model or feature in use.

A day spent attaching long files in a long conversation can therefore allow a different number of messages than a day of short questions.

**Identify the limit:** Pro has a five-hour limit on the session and a weekly usage limit. Because the weekly limit applies across all models, picking another model does not bypass it.

**Ways to continue working:**

1. *Use a limit reset, if the account has one.* A limit reset returns the five-hour session limit or the weekly usage limits to full. This option applies only to a subscriber who has a reset available.
2. *Enable usage credits.* Pro subscribers can turn on usage credits to keep working with Claude beyond the usage that the plan includes, without leaving Pro.
3. *Change plans.* The Max and Ultra plans give individuals more usage than Pro does, which suits someone who reaches Pro's limits regularly.